**My .NET app threw "AWS credentials not configured."**

*I inherited a C# service that calls Claude on Bedrock. Where does this message come from, and what should the host have set?*

It comes from the guard in the client setup. The Anthropic C# SDK's `AnthropicBedrockClient`, in the `Anthropic.Bedrock` namespace, is constructed from environment credentials, and the `??` throws when the helper returns null:

```csharp
using Anthropic.Bedrock;
using Anthropic.Models.Messages;

AnthropicBedrockClient client = new(
    await AnthropicBedrockCredentialsHelper.FromEnv()
    ?? throw new InvalidOperationException("AWS credentials not configured.")
);

var response = await client.Messages.Create(new MessageCreateParams
{
    Model = "us.anthropic.claude-opus-4-6-v1",
    MaxTokens = 256,
    Messages = [new() { Role = Role.User, Content = "Hello, world" }],
});
```

Configure AWS credentials on the host and set `AWS_REGION`, which supplies the region, to one that `us.` covers, such as `us-west-2`. US routing itself comes from `Model`. Claude Opus 4.6 also needs an SDK version from before API version `2026-10-21`.